**The 2.1.288 resume fix, removed in Claude Code 2.1.318**

The 2.1.288 fix in Claude Code kept the model's earlier thinking when a user resumed a conversation that had been started on version 2.1.286 or earlier. Anthropic removed that fix in version 2.1.318. As a result, the earlier thinking in those older conversations can now be dropped on resume.